**What to log when a prefilled call is rejected**

A log line that records only "400" leaves a developer guessing about a failed Messages API call to a Claude 4.5 or earlier model such as Claude Opus 4.5. The closing `assistant` text, called a prefill, might have ended in whitespace, or the request might have carried `output_config.format` as well. Either mistake produces that status. The Claude API explains the cause inside the error itself, so the value worth logging next to the status code is the error's `message`.